When planning how long an application can keep sending a particular Claude model, the thing to check is the exact ID in its requests. A project that uses `claude-sonnet-4-6` for one feature and `claude-opus-4-6` for another has two timelines to track, even though both models belong to the Claude 4.6 generation. Dated or dateless, each model ID comes with its own distinct deprecation and retirement schedule.